**I set `event_deltas[]=agent.thinking` on the Bedrock session stream, expecting reasoning text to flow in the way message text does. No fragments come. What did I get wrong?**

The two preview types behave differently. On the Stream Events endpoint for Managed Agents on Amazon Bedrock (beta Claude API), `event_deltas[]` selects which event types send previews before the finished event.

Requesting `agent.message` streams `content_delta` fragments of the agent's response. Requesting `agent.thinking` is start-only: you get a signal that the agent has begun extended thinking, with no fragments after it, and the `agent.thinking` event itself concludes the preview. That suits a "thinking" indicator. For text to render incrementally, request messages:

```http
GET /anthropic/v1/sessions/{session_id}/events/stream?event_deltas[]=agent.message
```